A quarterly board pack for a regional bank group needs Claude costs for each project in every subsidiary, with a column per model. The developer asks for 90 days at once with the group's top-level key and gets a `400` error.

Two limits are broken. In the beta usage and cost analytics API (header `analytics-usage-cost-2026-08-24`), a parent organization's key that groups by `claude_project_id` has one permitted shape:

- `group_by[]` holds no other dimension, so `model` is out. `cost_type` and `token_type` don't count as other dimensions.
- `time_bucket_width` is `1d` or not set. Setting it makes `ending_at` required.
- The range is 31 days at most.

The developer drops `model` and splits the quarter into ranges of up to 31 days, each sent with `group_by[]=claude_project_id`. Each organization that the request reads must also have access to project tags.